Whether a participant's video is on, or their audio muted, takes one expression each in the partner-built Zoom plugin's Windows example for the Zoom Video SDK:

```cpp
bool isOn = user->GetVideoPipe()->getVideoStatus().isOn;
bool isMuted = user->getAudioStatus().isMuted;
```

The first appears in `onUserVideoStatusChanged` and the second in `onUserAudioStatusChanged`. In both, `user` comes from `GetItem(i)` inside a loop bounded by `GetCount()`. `onUserJoin` and `onUserLeave` iterate identically, since all four callbacks are handed an `IVideoSDKVector<IZoomVideoSDKUser*>*`.